Meeting transcripts in a town council minutes tool exist only as text in memory. Before sending one to Claude, the Rust code writes it to a temporary file, uploads it from there, and cleans up afterward.

That detour can go, because the Anthropic Rust SDK (beta) builds an `Upload` from either place. `Upload::from_bytes()` takes the in-memory content plus a file name and is not awaited. `Upload::from_path()` reads from disk and must be followed by `.await?`. Both accept `.content_type(...)` to set the file's type:

```rust
// Content already in memory: no await
let upload = Upload::from_bytes("The motion passed.", "minutes.txt").content_type("text/plain");

// A file on disk: awaited
let upload = Upload::from_path("agenda.pdf")
    .await?
    .content_type("application/pdf");
```

Either value is then sent with `client.files().upload(upload).await?`.